Claude Tag, the product for tagging @Claude in Slack, is described by Anthropic as gaining understanding of an organization over time. Anthropic's claim is that the longer Claude works with a team, the more it understands three things: how the organization thinks, how decisions get made and who owns what.